Once a month, an accounting practice runs an agent that sorts expense receipts on its own file server. The developer dislikes keeping a process polling around the clock for a job that appears so rarely.

Claude Managed Agents supports this pattern in a self-hosted sandbox, an environment created with `config: {"type": "self_hosted"}`, where Anthropic runs the agent loop and the tools execute on the customer's infrastructure. An always-on `EnvironmentWorker.run()` loop is optional there. The practice can register a webhook for the `session.status_run_started` event and let that event wake the worker.

Each delivery triggers the same sequence. The service verifies the delivery, drains the environment's work queue with the SDK's work poller until nothing is left, and hands every claimed item to `handle_item()`, which services one already-claimed item. The drain belongs in a background task, since a session run outlasts the webhook delivery timeout.